**Our ticket router returned a blank category and no exception. We copied Anthropic's Python example. Shouldn't it have crashed?**

A blank value is what that code produces when the expected tag isn't in Claude's reply. The prompt asks for a summary inside `<summary>` tags and a label inside `<intent>` tags, and `re.search` looks for each pair. When a search finds nothing, the example substitutes an empty string instead of failing:

```python
summary = summary_match.group(1).strip() if summary_match else ""
intent = intent_match.group(1).strip() if intent_match else ""
```

The two fallbacks are independent, so you can get a summary with an empty intent or the reverse. A refusal is a separate case: the deployed function raises a `RuntimeError` when `message.stop_reason == "refusal"`, before any tag parsing takes place.